**We have two Compliance API keys, one for the parent organization and one restricted to a single organization under it. Did the December 2026 Activity Feed change affect both?**

Only the restricted key. As of December 8, 2026, Compliance API keys restricted to one organization could read more of the Activity Feed. They began returning three extra kinds of activity: sign-ins, sign-outs, and changes to the parent organization's security settings. Keys for the parent organization went on returning the same activities as before.

If your restricted key didn't show the new activities right away, that fits the rollout, because the change reached parent organizations gradually. When you read the feed, keep paging until `has_more` is `false`, since a page can hold fewer than `limit` activities.